**We launched with only session events enabled on our Managed Agents webhook endpoint. If I add `vault_credential.refresh_failed` now, will the failures from last week come through?**

They won't. Anthropic decides who receives a Managed Agents webhook event at the moment it is emitted: only endpoints subscribed to that `data.type` right then get it. An event emitted while no endpoint was subscribed to its type is never delivered, and a later subscription triggers no backfill. Adding `vault_credential.refresh_failed` (which fires when an MCP OAuth vault credential fails to refresh) under Manage -> Webhooks in the Console covers only failures that happen afterwards. Before shipping a feature, list the event types it depends on and subscribe to them ahead of time.